**What an MCP Server Card contains**

An MCP Server Card, the static JSON description of a remote Model Context Protocol server defined in SEP-2127, states the server's name and version and lists one or more remotes. Every remote carries a URL, which may contain `{var}` templates. Alongside the URL, a remote declares the headers and variables it needs and the protocol versions it supports. These contents are advisory, and the live connection's value wins wherever the two disagree.